Keeping spend within what an agency has obligated is the purpose of a hard not-to-exceed cap on usage charges. Under this billing model, an agency pays for the usage itself in fixed increments and is not charged any fee per seat. Anthropic uses this model for Claude for Government, its offering for federal and state agencies.